**Troubleshooting: `design_project_viewed` events in the Compliance API feed**

**Symptom: people open Claude Design projects, yet GET `/v1/compliance/activities` returns no new `design_project_viewed` events.**

This is expected. The activity type, which recorded a read of a project's content with the reader as actor, is retired, and project content reads are no longer recorded. Any events of this type still in a feed describe reads from the time when it was active.

**Symptom: an older event is present, but the kind of read is unclear.**

Look at `surface`, which has five values:

- "project": the project was opened.
- "project_data": the full contents were read or made readable.
- "file": one of the project's files was read.
- "version": a saved version of the files was read, contents included.
- "export": an authenticated export of the contents was requested.

**Symptom: someone browsed version history and no "version" event exists.**

Browsing that lists names without contents was not recorded.

**Symptom: "project_data" does not say whether conversations were read.**

Two operations share this value and cannot be told apart. One is a direct data read, which also includes the project's conversations when the reader's access extends to them. The other is a render-token request, which exposes the project's files for the lifetime of the token.

**Symptom: the reader was never invited to the project.**

The optional `access_via` field shows how the viewer was authorized. An individual invitation is "member_grant". The other routes are "owner", "org_link" for org-wide link sharing, "trusted_service" for an authorized agent, and "design_system_reference" for an indirect read of a design system through a project that uses it.